The organization user role on Claude Platform still leaves a route to a Developer API key: a workspace where you are a Workspace Developer, Workspace Limited Developer, or Workspace Admin. Open the API keys page in the Claude Console and click **Create key**. The dialog may begin by offering other ways to connect, in which case click **Somewhere else**. Finish by setting **Scope** to that workspace.